**Task ID and `keepAlive` in SEP-1686 leave the operation unchanged**

The task ID and the `keepAlive` duration are the pieces of task information discussed in SEP-1686, a Model Context Protocol (MCP) proposal created 2025-10-20. The task ID identifies the task, and `keepAlive` is its retention duration in milliseconds. They affect only how a result is retrieved and retained, not what the request does. A `tools/call` request performs the same operation whether or not it includes task metadata. The proposal is a historical record of the experimental tasks feature in the `2025-11-25` specification.